Okta is an example of an identity provider that requires the sign-in redirect's port to match exactly, whereas Microsoft Entra ID accepts any loopback port. Claude Desktop on 3P picks a free port for each sign-in unless told otherwise, which suits Entra ID. For an exact-match provider, the administrator registers `http://127.0.0.1:<port>/callback` and enters the same port as the integer `redirectPort` in `inferenceIdpOidc` (version 2.7032.0 and later). Only where the registered URI names localhost, as `http://localhost:<port>/callback`, does the host choice move from `127.0.0.1` to `localhost`, through the enum `redirectHost`.